`client.beta.organization.analytics.usage.list` and `client.beta.organization.analytics.cost.list` are the SDK calls (Python spelling) for the Usage and Cost Analytics API, which is in beta. They correspond to `/v1/organizations/analytics/usage` and `/v1/organizations/analytics/cost` in the Claude Admin API and serve Console and Claude Enterprise organizations alike. Although it shares the `.analytics` accessor, this API is separate from the Claude Enterprise Analytics API. The `ant` CLI commands are `ant beta:organization:analytics:usage list` and `ant beta:organization:analytics:cost list`.